Management & Ownership is a part of the initiating-coverage skill's report template, in the equity-research plugin of Anthropic's anthropics/financial-services repository. Under Key Executives it calls for an entry for each executive, headed `[Name] - [Title]` and followed by a bio paragraph. That paragraph covers current role and responsibilities, prior experience and track record, key accomplishments at the company, and education or credentials.